**Why a subagent seems unaware of the parent's instructions (Claude Agent SDK)**

Rules written in the main agent's system prompt are not passed down to an ordinary subagent, and neither is the complete history of the parent's conversation. Skill content is absent at startup as well, unless the skill appears in the `skills` list of the subagent's `AgentDefinition`. These gaps apply to non-fork subagents, the kind that begin in a fresh conversation. A fork differs in that it inherits the parent conversation.